A product designer is labeling buttons for an online language school and can't remember whether the instruction should read "Login to continue" or "Log in to continue". Her teammates have used both.

The brand-review skill in Anthropic's Marketing plugin recommends maintaining a list of preferred terms alongside their incorrect alternatives, and its own list settles this case by part of speech. As verbs, the two-word forms are preferred: "sign up" rather than "signup", "log in" rather than "login", and "set up" rather than "setup". The closed forms have other jobs. "Signup" is the noun form, while "login" and "setup" are the noun/adjective forms.

Her instruction uses a verb, so it becomes "Log in to continue". A label such as "login page" keeps the single word. She starts a shared table with "Use This", "Not This" and "Notes" columns, as the skill's list has.